**Q: Three needs for our Claude Enterprise plugin: run a check automatically before tool use, reach our CRM data, and let Claude run an internal command-line tool. Which pieces do I package?**

Each need matches one plugin component.

The automatic check is a hook, an action that runs by itself when an event occurs in a session, such as before Claude uses a tool.

Reaching the CRM calls for an MCP server, which is a Model Context Protocol connection from Claude to tools and data in another system.

The internal tool goes in as a CLI, a command-line program that the plugin lets Claude run.

A Claude Enterprise plugin can contain any combination of components, so all three can go in the same package.